**Viewing results from an existing eval harness**

A team whose eval harness stores runs in its own directory shape can still view them in the claude-api skill's `/claude-api hillclimb` report, provided the full viewer (`build-report.mjs`) is in use. The bridge is usually a few dozen lines written to the skill's report schema in `shared/evals/report/`. That code declares the team's metrics, derives `RepResult.perf` from `usage`, and builds `Turn[]` out of raw content blocks. Called an adapter, it is passed straight to `render()`.